**Handling inconsistent results when testing a skill's description**

An identical prompt may activate an Agent Skill on one attempt and not on the following one, since the behavior is nondeterministic. The fix is repetition: try every test query multiple times, starting with 3, and divide the invocations by the number of runs. Against a default threshold of 0.5, a query meant to trigger the skill must score higher, while a query meant not to trigger it must score lower. Two invocations in three runs would pass a should-trigger query. This fraction is called the trigger rate.